Bertrand, a DevOps contractor for a bicycle manufacturer, has one identity-based access entry already set up for Claude. A second team's working area must now be attached to it, and he wants to confirm afterwards which areas are attached.

The entry is a federation rule, a workload identity federation (WIF) resource, and the areas are workspaces. The Claude API's beta reference gives a single path for both tasks:

```
POST /v1/organizations/federation_rules/{federation_rule_id}/workspaces
GET  /v1/organizations/federation_rules/{federation_rule_id}/workspaces
```

Add Federation Rule Workspace, the `POST`, adds a workspace to the rule. List Federation Rule Workspaces, the `GET`, lists the rule's workspaces. Admin API keys are not accepted for either call, so Bertrand uses an OAuth access token with the `org:admin` scope, from `ant auth login --scope org:admin` or a workload identity federation rule.